The hookify plugin, kept in Anthropic's claude-plugins-official repository, lets Claude Code users define rules as markdown files with YAML frontmatter, and each rule names an event type in its `event` field. Five values exist. `bash` matches Bash tool commands. `file` matches the Edit, Write and MultiEdit tools. `stop` matches when the agent wants to stop and is meant for completion checks. `prompt` matches when the user submits prompts. `all` matches all events. The rule template lists the choices this way:

```markdown
event: {bash|file|stop|prompt|all}
```